**curl returns an auth error on `/v1/organizations/service_accounts`. Same `x-api-key` header works on other Admin API calls. Why?**

That header can't work there. The Claude Admin API endpoints that manage Workload Identity Federation (WIF), meaning service accounts, federation issuers and federation rules, reject Admin API keys. They share the `https://api.anthropic.com/v1/organizations/` prefix with the rest of the Admin API, which makes the mix-up easy, but they authenticate differently.

Each request needs two things: the API version header, and an OAuth access token carrying the `org:admin` scope, which curl sends in an `authorization: Bearer` header. Anthropic grants that scope only to users and service accounts with the admin role. You get such a token from your own login or from a federated workload, and a federated token cannot perform every operation.